**Snowflake warehouse billing**

A Snowflake warehouse is billed per second while it is running. Each start or resume carries a 60-second minimum, and an auto-resume from the suspended state counts as one. Queries that land on an already-running warehouse do not each incur that minimum. A suspended warehouse resumes automatically on the first query and suspends again after idle time. The Snowflake SQL API v2 reference in the snowflake-api skill of Anthropic's claude-tag-plugins repository recommends `XSMALL` for metadata work and small scans.